**Always ask, Always allow and Blocked: three settings in Claude's Microsoft 365 write tool change**

Anthropic's changelog notice for Team and Enterprise accounts, titled "Microsoft 365 connector write tools turning on by default," involves three settings. Each plays a different part in the rollout that starts December 9.

| Setting | Role in the change |
|---|---|
| Always ask | Off-by-default write tools that no admin has blocked will gradually turn on with this setting, for eligible organizations that first added the connector before November 9. |
| Always allow | Claude may use the tool without asking anyone first. |
| Blocked | A tool or connector saved as Blocked stays Blocked. |

Blocked is the simplest case. Anthropic states that saved settings are kept, so the rollout does not reverse a block, whether it was placed on one tool or on the whole connector.

Always allow reaches beyond a single situation. Anthropic notes that Claude's use of such a tool without a prior request extends to "Automatically approve" mode, and also to some scheduled tasks.

The settings interact when write tool choices are saved in Connectors, Claude's place for reviewing these tools. A save takes effect immediately, and unblocked tools turn on. Members' earlier Always allow choices can then take effect as well, which means Claude may no longer ask before using the tools concerned.

As an illustration, suppose an admin blocks one write tool, leaves a second unblocked, and saves. The first tool is off. The second turns on at once, and if a member had earlier chosen Always allow for it, Claude may stop asking before using it.